`af` is a CLI (command-line interface) tool provided by Astronomer Data Agents, a Claude plugin for Apache Airflow and Astronomer. It is meant for interacting with Airflow from the terminal. The plugin's marketplace listing gives examples of what its commands do: list DAGs (Airflow's pipeline definitions), trigger runs, inspect task logs, and check environment health. All of this can be done without leaving the coding session.